**`tool_addition` and `tool_removal` with async calls**

`tool_addition` and `tool_removal` blocks belong to mid-conversation tool changes, a beta feature of the Claude Messages API. A `tool_addition` block defines a tool during the conversation, and a custom tool defined this way can have async calls. A `tool_removal` block withdraws a tool. After the withdrawal, a call to that tool still accepts late results, which are results sent for an earlier call.